**How does an MCP client and server agree on a version now? I can't find the handshake step.**

You can't find it because revision `2026-07-28` of the Model Context Protocol (MCP) specification has no negotiation handshake. Each request states the protocol version that it is using, and the server judges that request on its own: it returns a result if it supports the version, and it returns an `UnsupportedProtocolVersionError` if it does not. After such an error, the client retries with a version that both sides support. Agreement therefore happens request by request, with no opening exchange that fixes one version for everything that follows. The `initialize` handshake you may remember belongs to MCP revisions `2025-11-25` and earlier.